The head of sales at a software startup is deciding whether AI features actually win deals. He wants an example with a number attached, and he wants to know how that number was reached.

Anthropic's case study of Pelanor offers one. Pelanor is a small European company with a FinOps platform, which helps enterprises understand their cloud spending. The case study says Claude-powered features accounted for 40-50% of Pelanor's new business, which it also describes as nearly half. The basis matters: the figure rests on what prospects prioritize during evaluations, the stage when potential customers assess the product. The share also applies to new business specifically. The Claude-powered features described in the case study include conversational answers about cost spikes and automatic reports on cost anomalies.